A university IT officer is asked to let researchers' Claude Code plugins edit each researcher's personal settings. She wants to know how far such a plugin could go and what would still restrain it.

The option in question is `allowModsToWriteUserSettings`, part of the `sec-default` mod built into Claude Code. With it on, a person's mod (a plugin whose behaviour lives in a hooks module) can write the user settings file, so it can set `autoMode`, `permissions`, `hooks` and `env` there and remove the person's own deny rules. This applies also where the host sets `CLAUDE_CODE_RESTRICT_PERSONAL_CONFIG`, and it includes a mod the model wrote into dev-mods.

Managed values still win over whatever the mod writes. The controls beside the option are `allowManagedPermissionRulesOnly`, `allowManagedHooksOnly` and `forceHotReloadPrompt`; the last one asks the person before mods in a session's dev-mods folder load. The option itself stays off unless managed settings give it the literal `true`.